Product descriptions for a furniture retailer come from an agent on Claude Platform on AWS that looks up specifications, compares listings and then writes. Some runs sprawl, and the team wants Claude to know roughly how much it may spend. A colleague suggests pairing that with a Mythos model.

Task budgets give Claude an advisory token total for the whole loop. They are in beta on the Messages API and need the header `task-budgets-2026-03-13`. On Claude Platform on AWS, no Claude Mythos model appears among those supported, so the colleague's pairing is out. The team can pick from eleven models: Claude Fable 5.2, Claude Fable 5.1 and Claude Fable 5; Claude Opus 5.6, Claude Opus 5.5, Claude Opus 5, Claude Opus 4.8 and Claude Opus 4.7; Claude Sonnet 5.6 and Claude Sonnet 5.5; and Claude Haiku 5.5.